**My event stream closed during a quiet stretch, with no error at all. Does that mean the session is finished? How should an async tools client cope?**

A closed stream isn't proof of that. In Claude Managed Agents (beta, header `managed-agents-2026-04-01`), a stream can drop, and the server may also end it without an error once several minutes pass with no event.

With async tools, the agent works while your client runs its calls, so prepare for the interruption. Save two things in storage that survives your client process:

- the ID of each call, written before you start the call
- the result of each call, written before you send it

When the stream ends early, reconnect to the session. The saved IDs show which calls you already started, and the saved results are there to send.